**Role and access for connecting a customer's bucket to EFS**

The Organization Admin role is required of whoever sets up a customer's own bucket for Enterprise Frontier Safeguards (EFS) on Claude Platform. The role alone isn't enough, because the organization also has to have access to EFS. A further requirement is conditional: an organization that registers the customer's key needs access to customer-managed keys as well. Check the organization's access before starting the setup.